Ingrid, a platform engineer, wrote a `UserPromptSubmit` hook for Claude Code that blocks any prompt lacking a ticket number. One afternoon her claude.ai usage limit reset, but the paused task didn't resume, and Claude Code reported that the continuation hadn't run.

The cause lies in how automatic continue works in Claude Code v2.1.234 or later. At the reset, Claude Code prompts Claude to pick the task up where it stopped, and a `UserPromptSubmit` hook can block that continuation prompt. When it does, the wait ends without continuing the task. A failure before the continuation prompt reaches the model ends the wait in the same way.

In both cases Claude Code tells you that the continuation didn't run. To get the work moving again, Ingrid sends a prompt herself, one that her hook accepts.